**Comparison: Switches, Variables and Fields Added in Claude Code 1.0.58 to 1.0.84**

Claude Code is adjusted through environment variables, settings and command-line flags, and its hooks (commands run at named events) have variables and JSON fields of their own. The table compares a set of these by purpose and release.

| Name | Purpose | Version |
|---|---|---|
| `CLAUDE_PROJECT_DIR` | Environment variable for hook commands | 1.0.58 |
| `CLAUDE_CODE_AUTO_CONNECT_IDE=false` | Disables IDE auto-connection | 1.0.61 |
| `CLAUDE_CODE_SHELL_PREFIX` | Wraps Claude and user-provided shell commands run by Claude Code | 1.0.61 |
| `--settings` | Loads settings from a JSON file | 1.0.61 |
| `systemMessage` | Hook JSON output field for displaying warnings and context | 1.0.64 |
| `disableAllHooks` | Setting to disable all hooks | 1.0.68 |
| `USE_BUILTIN_RIPGREP=0` | Opts out of the built-in ripgrep | 1.0.84 |

Three entries turn something off, each with a different target: IDE auto-connection, hooks, and the built-in ripgrep that became the default in 1.0.84. The ripgrep story began earlier for some Linux users, because the Alpine and musl-based distribution support added in 1.0.73 required a separate ripgrep installation.

Other entries give hooks more to work with. Beyond `CLAUDE_PROJECT_DIR` and `systemMessage`, version 1.0.59 exposed PermissionDecision to hooks, including "ask", and gave the UserPromptSubmit hook support for `additionalContext` in advanced JSON output.